**Reading the path of an MCP extension snapshot**

```
specification/beta/tasks/2026-07-28/
```

This path names a stage (`beta`), an extension (`tasks`) and a dated snapshot (`2026-07-28`) of a Model Context Protocol (MCP) extension specification. Earlier, `ext-tasks` and `ext-apps` placed such snapshots, along with their `draft/` directories, right beneath `specification/` with no per-extension directory. Anyone looking for them now should look inside the extension's own directory. The relocation is part of the transition in SEP-3392, the Extension Lifecycle proposal created 2026-09-25.